After timing, a change to a Claude application may turn out faster but lower on the project's eval by more than normal run-to-run noise, as could happen with lower effort or a smaller model. Whether `/claude-api latency-optimize` keeps that change depends on the quality limit. Under the default, every fitting change is tested but this one is discarded, because it scores below the current setup; that level is "No drop". The other level keeps it and is named "Allow a quality drop".